Before approving a new nightly job that updates plugin versions, Kofi, who administers his company's GitHub organization, asks what he must install and which credentials he has to create.

For the `bump-plugin-shas` action from the anthropics/claude-plugins-community repository, he installs no app and adds no secrets beyond the default token. The action refreshes pinned commit SHAs in a plugin marketplace and opens a pull request with the changes, so the workflow that calls it needs only two permissions:

```yaml
permissions:
  contents: write
  pull-requests: write
```

The `github-token` input already defaults to `${{ github.token }}`, the workflow's default token. No GitHub App is required because the action runs `claude plugin validate` inline before opening the pull request, which makes the workflow run its own CI evidence.